User filters, as the slack-search skill calls them, narrow a Slack search by sender or recipient. The skill is part of the partner-built Slack plugin in the GitHub repository anthropics/knowledge-work-plugins, and it lists three such filters:

- `from:<@U123456>` returns messages from a specific user identified by ID (the ID here is a placeholder).
- `from:username` returns messages from a user identified by Slack username.
- `to:me` returns messages sent directly to you.